Before linking the organization its staff use for Claude to the one carrying customer traffic, a company should consider which Anthropic programs it intends to apply for. This link, made for the Enterprise Frontier Safeguards (EFS) beta, can exclude certain access levels. A conversation with the Anthropic account team should come first if the planned application is for a Cyber Verification Program access level.